# Questions and Answers: Origins and Status of the Skills Over MCP Working Group

**What does the group do?**
It defines how agent skills, meaning rich and structured instructions for agent workflows, are discovered, distributed and consumed through the Model Context Protocol (MCP).

**Was it always a Working Group?**
No. It started as an Interest Group on 2026-02-01, the date its experimental repository was also created. The conversion to a Working Group came on 2026-04-16.

**What governed the group before it had a formal charter?**
The README of the `experimental-ext-skills` repository acted as its de facto charter. That arrangement dated from before SEP-2149, the proposal through which MCP's charter process was established.

**Which came first, the charter or Working Group status?**
The charter came first. It was formalized from the README on 2026-04-14, while the group was still an Interest Group, and the change of group type followed two days later.

**Has the group delivered the specification it set out to produce?**
Yes. Its success criterion for specification was a published Resources-based Skills extension, and Final SEP-2640, the Skills Extension proposal, achieved it. The extension's identifier is `io.modelcontextprotocol/skills`.

**Does a finished specification end the group's work?**
It does not. The Working Group maintains the official extension, and its current work centers on implementation support, interoperability and the evolution of the published extension.